**Waiting for the wrong signal in a greenhouse controller**

A tomato grower's software opens roof vents through a function on its own server. The first version used the Claude Messages API. The developer is now building a second version on Managed Agents and has copied over the old wiring, expecting it to fit unchanged.

Both products support a developer's own tools, but usage differs by product:

- **Managed Agents:** declare the vent tool on the agent with `type` set to `"custom"`. When Claude calls it, the call arrives as an `agent.custom_tool_use` event, so that is the event the greenhouse code has to watch for.
- **Messages API:** define the tool in the request's `tools` parameter, and send each result back as a `tool_result` block.

For the grower, the vent tool's definition moves from the request onto the agent, and the handler is rewritten around `agent.custom_tool_use` events.